OffDeal is an AI-native investment bank based in North America that helps founder-led businesses sell their companies. It pairs bankers with software engineers and offers full-service mergers and acquisitions (M&A) advisory to businesses that make $1 to $20 million in annual profit. Anthropic's customer case study on OffDeal describes that group as the largest segment of the market by deal count and, historically, the least served. The case study lists OffDeal as a small financial services company that uses the Claude Agent SDK and the Claude Platform.